**A 400 for Bedrock-prefixed body fields**

A client that gets a 400 from the Claude apps gateway on `/v1/messages` should check whether its request body contains a field whose name begins with `amazon-bedrock-`. The gateway rejects such fields on certain Amazon Bedrock upstreams, meaning the inference destinations listed in `gateway.yaml`. One case is an upstream configured to log fired guardrail filters to the audit log through `guardrail_trace`, a key available with Claude Code v2.1.314 or later on the gateway server.